**Q: Chatty background, sorry: our weather bot must look up live data, never guess. Claude Sonnet 5.6 won't let me force the tool. How do I get the lookup to happen?**

Claude Sonnet 5.6 returns a 400 for `tool_choice` `any` and `tool`, as do Claude Sonnet 5.5, Claude Opus 5.5 and 5.6, Claude Fable 5.1 and 5.2, and Claude Mythos 5.1 and 5.2. On these models the Claude API replacement has three parts:

1. Set `tool_choice` to `{"type": "auto"}`.
2. State the expectation in the prompt, such as "Use the get_weather tool to answer".
3. Check the response for a tool call, and retry if none was made.

The third step is required, since `auto` leaves the decision to Claude and a response can come back without any call.